Tool Search is one of the tools on Claude Platform, listed alongside others such as Code Execution, the Bash tool and the Memory tool. It has a setup of its own, and there is guidance on when to use it. Tool Search also interacts with the cache, which makes that interaction part of what a developer learns before adopting it in a Claude API application.